**Q: Our Claude Code server-managed settings have permission rules and hooks. Those cover chats and tasks in the Claude tab as well, right? We're on Claude Desktop on 3P with the Claude API.**

No. In Claude Desktop 20.24353.0 or later, with `inferenceProvider` set to `anthropic`, starting a task or chat in the Claude tab can make the app ask Anthropic for the Claude Code server-managed settings. However, the permission rules and hooks in those settings don't apply to tasks and chats.

Once the app has the settings, new tasks and chats do follow some variables in `env` that reduce Claude Code's telemetry to Anthropic. Seeing the app request the settings is no sign that your rules or hooks are enforced in the Claude tab.